# The `memory_version` object in the Claude API

A memory store keeps a version history, and each entry in it is a `memory_version` object. The beta List Memory Versions endpoint of the Claude API returns these objects in its `data` array. Six fields identify a version and the change it records.

- `type` is always `"memory_version"`.
- `id` is a unique `memver_...` value.
- `created_at` is the time of the write, in RFC 3339 format.
- `memory_id` (`mem_...`) and `memory_store_id` (`memstore_...`) place the version in its memory and store.
- `operation` is `created`, `modified` or `deleted`.

Seven more fields are optional: `content`, `content_sha256`, `content_size_bytes`, `created_by`, `path`, `redacted_at` and `redacted_by`.

## Describing the text

The `content` field holds the memory's UTF-8 text as of that version. It is `null` under `view=basic`, on a `deleted` version, and whenever `redacted_at` is set. The byte count in `content_size_bytes` and the 64-character lowercase hex SHA-256 digest in `content_sha256` do not depend on `view`. Only redaction or a `deleted` operation makes them `null`.

## Describing the author

The `created_by` field is `null` when the author wasn't recorded. Otherwise it takes one of four shapes.

| `type` | ID field | Represents |
|---|---|---|
| `session_actor` | `session_id` (`sesn_...`) | An agent acting during a session |
| `api_actor` | `api_key_id` (`apikey_...`) | A direct caller of the API |
| `user_actor` | `user_id` (`user_...`) | A human, for example in the Anthropic Console |
| `service_account_actor` | `service_account_id` (`svac_...`) | A workload, for example via Workload Identity Federation |

An `apikey_...` value identifies the key and is not the secret itself.